A company that wants to put Claude into a commercial application needs to know when it can begin building on the API. That point arrives when its Claude Console account has been funded, meaning usage credits have been bought for it. From then on, the Claude API can be used in the commercial application. Having an organization without purchased credits does not reach that point.